**Design note: what the hill-climbing workflow fixes and what it leaves open**

The `/claude-api hillclimb` workflow improves a Claude-powered app by repeated rounds of measurement and change against a fixed eval, a stable set of scored test cases. It divides its concerns into two groups: a few points of discipline that it holds firmly, and choices that belong to the developer.

*Firm positions.* The loop is simple, and discipline is what decides whether it works. Four habits make up that discipline:

- Read the transcripts of eval runs themselves, and give them more weight than patterns in summary statistics.
- Know which change was responsible for each effect.
- Keep a clean record of what has been tried.
- Avoid the self-deception of tuning on the very cases used for scoring.

The last habit determines how success is stated. The number that counts at the end is how far the test-set score has moved from where it started. A gain on cases that were read during iteration is not reported as the result.

*Open choices.* The workflow does not dictate which parts of the app to modify, how many rounds to spend or where the stopping point lies. Those are asked of the developer, who also approves a plan before the first round of the loop. Two teams with the same eval could therefore run quite different hill-climbs. One might permit wide changes over many rounds, and the other might restrict the scope and stop early. Both would still be held to the same four habits and would report the same kind of final number.